**Briefing: the status and licensing of anthropics/launch-your-agent**

Anthropic's GitHub repository anthropics/launch-your-agent holds a skill for Claude Code. The skill helps a technical founder build an agent on Claude Managed Agents (CMA), whether that agent is an internal worker, a piece of the founder's product or a customer-facing agent. It interviews the user about the goal, scopes a v0, launches it in the user's own account, grades it against the user's own definition of done and iterates. Anything bigger is laid out as an explicit v1/v2 plan.

*Status.* The repository's CONTRIBUTING.md file calls the project a "lightweight-track reference release". According to that file, it is not maintained and is not accepting external contributions, and the file names both kinds that are excluded: issues and pull requests. The README gives a matching notice near its top: "Reference implementation. Not maintained and not accepting contributions."

*Permitted reuse.* Although the project is closed to outside contributions, developers are welcome to build on the code. CONTRIBUTING.md tells readers to feel free to fork the repository and adapt it under the terms of the Apache 2.0 license. Both the README and CONTRIBUTING.md carry the header lines `Copyright 2026 Anthropic PBC` and `SPDX-License-Identifier: Apache-2.0`.

*Purpose.* The README describes the skill as educational, since it walks the user through composing managed-agent primitives to solve a problem. It also warns that explaining each step makes the skill more token-intensive than a purpose-built agent would be.